**`{"type": "enabled"}` looks valid to me, yet enabling async tools on my deployment returns a 400. What else gets checked?**

The API also looks at the agent's models. On a Claude Managed Agents scheduled deployment (beta), a model check happens at two moments: when you turn async tools on, and when you change the deployment's agent while async tools are already on. If a model doesn't support async tools, the request fails with a 400 error.

A well-formed `async_tools` value can therefore still be rejected because of the agent behind the deployment. Review which models that agent uses, then either give the deployment an agent whose models support async tools or leave the setting at `{"type": "disabled"}`. Separately, sending `null` for `async_tools` also gets a 400.